**If someone types "thanks!" while orchestration mode is on, do my instructions call for a swarm of subagents?**

They don't, if you follow Anthropic's orchestration mode example for the Claude API. Its switch-on reminder tells the model (`claude-opus-5-6` in the example) to "Work solo only on conversational or trivial turns," and a thank-you is conversational. Every substantive task, by contrast, is supposed to go through the Workflow tool, which splits work into subtasks run by parallel agents. Even then, the instruction is not to max out the tool. The reminder asks for a fan-out "sized to the problem's natural decomposition rather than the maximum the tool allows," so the example's 200-subtask cap is a ceiling and not a target.